**I keep seeing "MCP App" mentioned alongside Claude connectors. Is that a separate app I install, or what?**

An MCP App is interactive UI that an MCP (Model Context Protocol) server renders inside a Claude conversation. An interactive chart or an interactive map are typical examples. The UI comes from your MCP server: the server provides HTML, links it to one of its tools, and a host that supports MCP Apps displays it when that tool is called. If your tool's output would work better as something a person can look at and click than as a line of text, an MCP App is the feature to use. For the UI to render in Claude, the server has to be hosted where Claude can reach it.